**Starting a Claude Code scheduled task from a shell**

To start a Claude Code cloud scheduled task from a shell and hand it an alert message, send four headers (the bearer token, the beta header, the API version and the content type) plus a JSON body with a `text` field. Swap the sample task ID and sample token below for the Fire URL and token copied when the task's API trigger was added. The request targets the task's `/fire` endpoint, which is in research preview:

```bash
curl -X POST https://api.anthropic.com/v1/claude_code/routines/trig_01ABCDEFGHJKLMNOPQRSTUVW/fire \
  -H "Authorization: Bearer sk-ant-oat01-xxxxx" \
  -H "anthropic-beta: experimental-cc-routine-2026-04-01" \
  -H "anthropic-version: 2023-06-01" \
  -H "Content-Type: application/json" \
  -d '{"text": "Sentry alert SEN-4521 fired in prod. Stack trace attached."}'
```